**I log token usage for every message from my Go tool runner, and the compaction message shows 0 input and 0 output. Did it cost nothing? How do I even recognize that message?**

The zeros are expected, but you're reading the wrong field for the cost. With the `compact-2026-09-04` beta in the Anthropic Go SDK's tool runner, the compaction response, which carries the summary that replaces the history, reports 0 in its top-level `Usage.InputTokens` and `Usage.OutputTokens`. What the compaction cost is recorded in `Usage.Iterations`.

The runner hands you this response the same way as any other message. You can identify it by its `StopReason`, which is `compaction`, and you'll find the summary in its first content block. It also isn't counted against `MaxIterations`, the runner's limit on API calls.